**The VS Code extension still works after HIPAA was applied, so it's covered, right?**

*Asked by a developer lead:* Our Claude Enterprise org has the HIPAA configuration on. Claude Code in VS Code runs fine, and a couple of people use JetBrains. I took that as a sign they're included in our BAA.

That conclusion is mistaken. The Claude Code extensions for VS Code and JetBrains do keep working once the HIPAA configuration is applied, but your Business Associate Agreement (BAA) with Anthropic doesn't cover them. They aren't part of "(local mode)", which means local sessions in Claude Code in the terminal, Claude Code in the Code tab of Claude Desktop, or Cowork in Claude Desktop. For the complete list of Eligible Services, check Anthropic's HIPAA-ready offering Implementation Guide on trust.anthropic.com.